A Python Agent SDK session records its system prompt on the first request, and later requests reuse that recording. If you would rather have the prompt built anew for each request, `claude-agent-sdk` v0.2.153 or later offers a switch. It works with Claude Code's preset prompt (`SystemPromptPreset`) and with a custom prompt in object form (`SystemPromptCustom`), and it is the optional `snapshot` field set to `False`.

```python
from claude_agent_sdk import ClaudeAgentOptions

options = ClaudeAgentOptions(
    system_prompt={
        "type": "custom",
        "prompt": "You are an expert Python developer",
        "snapshot": False,
    },
)
```